To make competitive dynamics visible on a map of rivals, an analyst needs axes that reveal how those rivals differ strategically in the particular market. One axis can separate suites from point solutions (breadth vs depth), another can show market segment focus (SMB vs enterprise), and a third can show go-to-market approach (self-serve vs sales-led). Product complexity (simple vs powerful) and general-purpose against industry-specific products (horizontal vs vertical) complete the set. These five common axes come from the competitive-brief skill in the product-management plugin, published in Anthropic's knowledge-work-plugins repository on GitHub.